Searching a package registry for a token counter, the builder of a wedding-speech assistant found `gpt-tokenizer` for the JavaScript side and `tiktoken` for the Python worker, and installed both. The speeches are written by Claude, so neither package helps. Estimates from `tiktoken`, `gpt-tokenizer` or any similar tokenizer are wrong for Claude; `tiktoken`, which is OpenAI's tokenizer, runs roughly 15-20% low on typical text and much lower on code or non-English input.

Accurate numbers come from the Claude API's `count_tokens` endpoint (`POST /v1/messages/count_tokens`). Both halves of the product can call it through the Anthropic SDKs, passing the model ID used for generating the speeches, because counts differ by model.

In Python, with `client = Anthropic()`:

```python
client.messages.count_tokens(
    model="claude-opus-5-6",
    messages=[{"role": "user", "content": "Toast for my sister"}],
).input_tokens
```

In TypeScript, the equivalent is `await client.messages.countTokens({model, messages})`, with the result read from `.input_tokens`.